A genealogy site transcribes its users' family letters into summaries, none of them urgent, and separately runs a chat helper that resends one long style guide with every message. The owner budgets everything at list price.

Two discounts on the Claude API's base per-million-token prices apply. Batch API requests are 50% off, which suits the summaries. Prompt cache reads, which suit the repeated guide, cost a share of the base input price that depends on the model:

- 10% in general
- 5% on Claude Opus 5.6, Claude Opus 5.5, Claude Sonnet 5.6 and Claude Sonnet 5.5
- 2.5% on Claude Fable 5.2 and Claude Fable 5.1

On Claude Sonnet 5.6, at $2 per million input tokens, a cache read works out to $0.10 per million. Cache writes have their own pricing, which the budget also needs.